**Before I write my own scraper to feed pages into Claude, is there anything built in? I already know which pages I want.**

Look at the web fetch tool. Anthropic launched it in beta on September 10, 2025, and it allowed Claude to retrieve the full content of specified webpages. It also covered PDF documents, so a list that mixes ordinary pages with PDFs fits what the tool was built for. Your case matches the word "specified": you know the pages, and you want their complete content brought in for Claude to work with. Keep in mind that the September 2025 release was a beta.